Authorization and token endpoints are published, in the `fhir-developer` skill's example, as two nested extensions that each hold a `valueUri`:

```json
{"url": "authorize", "valueUri": "https://auth.example.org/authorize"},
{"url": "token", "valueUri": "https://auth.example.org/token"}
```

Their parent is the extension `http://fhir-registry.smarthealthit.org/StructureDefinition/oauth-uris`. Next to it, a `service` coding uses `SMART-on-FHIR` from `http://terminology.hl7.org/CodeSystem/restful-security-service`. Together they make up the SMART on FHIR declaration in `rest.security` of the sample FHIR CapabilityStatement that the skill provides in Anthropic's Claude for Healthcare plugin.